**Asking Claude to improve an eval**

An eval for a skill lists the attributes of a good output and what passing looks like for each. To improve one, the Claude Academy course AI Fluency for Scientists (beta) has the learner paste it to Claude with this prompt:

```
Here is an eval I wrote for my [name of your skill] skill:

[your eval]

How would you improve it? Point out any line that two people could grade differently, and anything important I left out. Suggest changes, but don't rewrite it for me.
```

Claude's suggestions are advice. The author chooses which to accept and decides what counts as good.